The messages endpoint of the Compliance API returns 503 Service Unavailable instead of transcript content when a Claude Enterprise organization's customer-managed encryption key (CMEK) can't be used. This concerns local session transcripts, which come from sessions on users' machines and are encrypted with that key. Listing is unaffected: the Compliance API continues to show the metadata for those sessions.